"We stay on the old one to keep costs predictable," says the maintainer of a public library's book-tagging tool. The Claude model was picked at launch, has been superseded since, and was never compared with alternatives.

A cost profile built from the code records this as a finding. When a Claude model is a generation or two behind the current one in its tier, moving up is itself a cost lever. Claude API spend is judged per completed task, so a model that finishes in fewer turns can be cheaper even at a higher sticker price.

The profile also notes which model and which `effort` level are set, and asks whether either was ever swept against an eval, meaning several options scored on the project's own test set. Model and effort changes are tradeoffs, so they come after free wins such as caching, one change at a time.